It is easy to assume that overriding one OpenTelemetry key on an Anthropic Python SDK client leaves the rest in place. That assumption fails for `with_options()`. Take a client constructed with a tracer provider and a content mode: a copy made with a one-key `open_telemetry` dict has that one key as its full option. The fix is to unpack `client.open_telemetry` first and put the change after it.

```python
client = Anthropic(
    open_telemetry={"tracer_provider": provider, "traces": {"content_mode": "content"}}
)  # provider is an OpenTelemetry TracerProvider

copy = client.with_options(
    open_telemetry={**client.open_telemetry, "conversation_id": "conv_42"}
)
```